A team lead at a freight company trims every tool description on the company's MCP server to a single tidy line, as she would a commit title. A teammate asks whether one line is enough for Claude, which uses these tools to answer dispatchers' questions about shipments.

Anthropic's guide to defining tools recommends at least three or four sentences per tool description. Claude never sees a tool's code and relies on the description to decide which tool can help, so the description needs room for what the tool does, when to use it, and what it can't do. For a shipment lookup, that could be one sentence on the job, one on calling it before rescheduling a delivery, one on not using it for invoices, and one on the driver details that it doesn't return.